Formatting just the file that Claude changed requires knowing its path, and in a Claude Code plugin the hook's input supplies it. A hook is an action Claude Code runs automatically, and a `PostToolUse` hook matching `Write|Edit` can start a script such as `scripts/format.sh` after each write or edit. The script calls Prettier through `npx` on the path, which `jq` reads from `.tool_input.file_path`:

```bash
f=$(jq -r '.tool_input.file_path') && npx prettier --write --ignore-unknown "$f"
```